**Is the set of marketplace report codes closed?**

*I assumed "stable codes" meant a fixed enum, so my parser throws on anything else. A reviewer says that's fragile. Who's right?*

Your reviewer. In the Claude Enterprise Plugins API, the reports from `validate_repository` and `validate_archive` use stable codes, but more codes might be added. A parser shouldn't fail on a new one, since its position in the report already tells you what it means:

- An unknown value in `manifest_error_code` means the content could not be validated.
- An unknown `error_code` on a `plugin_errors` entry means a synchronization would skip that plugin.
- An unknown `error_code` on a warning means validation found no reason to skip the plugin.

Replace the exception with a fallback branch keyed on location, and keep special handling for the codes that you already know.